**`interrupt()` in the Claude Agent SDK**

`interrupt()` stops Claude's response partway through and keeps the Agent SDK session open. You call it on the object that runs the session. In TypeScript that is the `Query` object returned by `query()` when `prompt` is an async generator, and in Python it is the `ClaudeSDKClient`. Interrupting is a feature of streaming input, the mode in which one session accepts several messages.

```typescript
// conversation is the Query object returned by query()
await conversation.interrupt();
```

```python
# client is a ClaudeSDKClient
await client.interrupt()
```